**Bug report? In one Managed Agents session, `stats.active_seconds` is larger than `usage.active_seconds`.**

That is expected when threads in the session run concurrently, because the two fields in Claude Managed Agents measure different things. `usage.active_seconds` counts the time during which one or more threads were running, and overlapping stretches count only once. `stats.active_seconds`, which sits in the timing-statistics object, adds up the time of each thread.

Suppose one thread runs from second 0 to 50 and another from second 20 to 80. Something was running for 80 seconds, so `usage.active_seconds` is 80. The threads ran for 50 and 60 seconds, so `stats.active_seconds` is 110. Use the `usage` value for how long the session was busy, and the `stats` value for total thread time.